The Mapbox connector's Claude marketplace listing gives two example prompts. The first asks for a 3D terrain map of the hike from the base of Mount Fuji to the summit, where clicking "Fly through" follows the trail to the top and the map otherwise rotates slowly around the mountain. The second asks for a five-day road trip looping New Zealand's South Island, starting and ending in Christchurch, with each day shown as its own route, 3D terrain turned on, and an elevation profile when a day is clicked.